Spring has come to a ski resort, and the service that writes daily snow reports with Claude won't run again until winter. Its developer wants the credential dead for the off-season but usable later without redeploying anything.

The reversible choice is **Disable**, found on the API keys page of the Claude Console (`platform.claude.com/keys/api-keys`). It stops a Developer API key, the secret sent with Claude API requests, and **Re-enable** brings the same key back. Through the Admin API, the key's `status` reads `"inactive"` while it is disabled and `"active"` after it is re-enabled.

One setting can block the return. If an organization admin has turned off **Allow creating new API keys**, which is on the Console's Security page, the key can't be re-enabled while it stays off. A key that expires in the meantime can only be deleted.